`request-id`, a header on the response, is one half of what support needs for a thinking problem on the Claude API. The other half is the error message in full. For a rejected thinking block, that means the entire line with its `messages` path, for example "messages.{i}.content.{j}: Invalid `signature` in `thinking` block" with the real positions filled in, not a paraphrase of it.